**Prompt review: a morning briefing request for Claude Cowork**

A colleague's first attempt at a daily briefing prompt for Claude Cowork read only "Catch me up on today." Compare it with the prompt that Claude Academy suggests:

```text
Run my morning briefing. Tell me what's on fire, what's due, who's waiting on me, and the three things I should do first. Keep it under a page. Tonight I'll ask you to run /update and you'll write the wrap: what got done, what slipped, and what tomorrow opens with.
```

**Comment 1: name the sections.** The first attempt asks for no structure. The suggested prompt lists four parts (on fire, due, waiting on me, top three), which gives the briefing a fixed shape that can be scanned in thirty seconds.

**Comment 2: cap the length.** "Keep it under a page" is the limit that makes this a briefing its owner will actually read rather than another inbox.

**Comment 3: don't wait for the plugin.** The prompt mentions `/update`, the evening wrap skill of the Productivity plugin. The colleague's plugins are managed by an admin and Productivity isn't available to them yet. They can skip installing it, since this prompt works without the plugin.

**Comment 4: two additions for a better draft.** Appending "flag anything you're not confident about" shows the reviewer where to look first in the draft. Placing a briefing that the colleague likes in the working folder gives Claude an example whose structure and voice it matches.